**`.mcp.json` in Claude Tag**

Claude Tag doesn't load the MCP servers listed in `.mcp.json`. This holds even when the file is checked into the repository that Claude clones, unlike `CLAUDE.md` files and skills, which do load from the clone. In place of those servers, a session in a Slack channel reaches external services only through the connections an admin set for that channel. Each connection holds the credentials for its service.